Marcus, a developer at a game studio, has a day's worth of team activity in a text string and the studio's report rules already uploaded. He wants one working Python request that turns the first into a report shaped by the second.

The uploaded rules are a custom Skill, a folder with a `SKILL.md` instruction file. With the Anthropic Python SDK, where `skill` came from `client.skills.create` and `activity_log` is his string:

```python
response = client.messages.create(
    model="claude-opus-5",
    max_tokens=4096,
    container={
        "skills": [
            {"type": "custom", "skill_id": skill.id, "version": "latest"}
        ]
    },
    tools=[{"type": "code_execution_20250825", "name": "code_execution"}],
    messages=[
        {
            "role": "user",
            "content": f"Generate the daily status report from this activity log:\n\n{activity_log}",
        }
    ],
)
```

`container.skills` attaches the Skill, and the code execution tool is required for Skills on the Claude API. No beta header is needed.